# Decision guide: where should a Code tab session run?

In the Code tab of the Claude Desktop app, you choose an environment when you start a session, and that environment determines where Claude runs and the way you connect to it. The choices are Local, Cloud, SSH, and WSL, with WSL offered only on Windows. The questions below cover the three options other than plain Local.

**Must the work continue after you close Claude Desktop?** Cloud fits this need. Cloud sessions use Anthropic-managed infrastructure by default, and shutting the app does not stop them.

**Does the project live on a machine you reach over SSH?** Choose SSH. Claude then executes on that remote host, which might be one of your own servers, a cloud VM, or a dev container. A task that is already running can continue while Desktop is disconnected. There is a limit, however: if you use a Claude account, the task can stop once that account's sign-in expires.

**Are you on Windows with a project built around Linux tools?** Pick WSL. The session stays on your own machine but runs inside a WSL 2 distribution, so Claude uses that distribution's Linux toolchain and its native paths.

| Situation | Environment |
| :- | :- |
| You will close the app and want the session to go on | Cloud |
| The code is on your server, cloud VM, or dev container | SSH |
| A Windows PC with a WSL 2 distribution and Linux tooling | WSL |
| Files on your computer, accessed directly | Local |